On certain connections, Claude Code limits how long a streaming request may go before its first response byte arrives. This limit is called the first-byte deadline. To change its length on those connections, set `CLAUDE_STREAM_FIRST_BYTE_TIMEOUT_MS` to a number of milliseconds. The figure is not always applied exactly as written, because Claude Code both clamps it and extends it. A variable exported in the shell, as below, lasts for that terminal session.

```bash
export CLAUDE_STREAM_FIRST_BYTE_TIMEOUT_MS="600000"
claude
```